**Troubleshooting: a Claude Tag change is refused in claude.ai or Slack**

**Symptom.** A person tries to edit Claude Tag's instructions, pick a different model, or switch Claude on or off, and claude.ai or Slack will not accept the change. An organization owner tries and gets the same result.

**Possible cause.** Read-only mode may be on. This organization setting makes both apps reject certain manual changes from any person, owners included. Besides on/off and other setting values, it covers attaching and detaching Claude Tag Bundles, which are what give Claude access to things such as repositories.

**How to confirm.** Querying the Claude Tag API (beta, Claude Enterprise organizations only) for the mode is not possible, since no endpoint reports it. Ask an owner to look at **API / Terraform read-only mode** on the **Advanced** tab of Claude Tag's **Slack** page in claude.ai.

**Resolution.** The next step depends on whether the API can make the change.

- If an endpoint exists for it, make the change through your scripts or Terraform configuration. The mode does not alter API responses.
- If no endpoint exists, as with disconnecting a Slack workspace, an owner has to turn the mode off on that same tab so that the change can be made by hand.

After the second route, ask the owner to turn the mode on again. Until that happens, it blocks none of the manual changes that it normally would.